**The follow-up `client.beta.messages.create` call after a pause**

The second `client.beta.messages.create` call in the Python keep-recent-turns pattern fetches Claude's reply once a request with `pause_after_compaction` has returned a `compaction` block. It belongs to threshold compaction (Claude API, beta) and sends both `betas=["compact-2026-01-12"]` and the `compact_20260112` edit. The `messages` it carries are the rebuilt list when a summary was written, and the complete, untouched history when none was.

```python
if compaction_block is not None:
    response = client.beta.messages.create(
        betas=["compact-2026-01-12"],
        model="claude-opus-5-6",
        max_tokens=16000,
        messages=messages,
        context_management={"edits": [{"type": "compact_20260112"}]},
    )
```